Samuel supports the phones at a manufacturing plant. His manager wants a small dashboard that shows the rules applied to an individual worker's Zoom Phone account and lets the team change them, so Samuel has to find the matching permissions.

Those rules are the user policy. In the granular scopes reference of the Zoom plugin in Anthropic's knowledge-work-plugins repository, which pairs each Zoom API endpoint with its OAuth permission strings, "Get user policy details" uses `phone:read:user_policy` and "Update user policy" uses `phone:update:user_policy`. Unlike the user profile endpoints, which also list a plain scope, both policy endpoints appear only with an `:admin` or `:master` suffix.

The dashboard reads and updates, so Samuel requests one read scope and one update scope from this set:

```
phone:read:user_policy:admin
phone:read:user_policy:master
phone:update:user_policy:admin
phone:update:user_policy:master
```